**Who runs what in a tool search response**

Work is split between Anthropic's servers and the application when Claude 4.5 or a later model uses tool search in the Claude API. The servers perform the search, and the application executes whichever tool Claude then calls. Only the application's part gets a `tool_result`, handled the same way as standard tool use. The block type shows which is which: `tool_use` is the call to run and answer, while `server_tool_use`, with its `srvtoolu_...` ID, is the search call that must never be given a `tool_result`.